Deduplication of plugin-provided MCP servers was improved in Claude Code 2.1.71, released March 7, 2026. If a plugin supplied a Model Context Protocol (MCP) server with the same command or URL as a manually configured server, the plugin's server was skipped. This prevented duplicate connections and duplicate tool sets. The `/plugin` menu showed which servers had been suppressed.